**A 400 error when sorting grouped or filtered plugin usage**

A request to the Claude API's Get Plugin Usage endpoint that uses `group_by[]`, or filters on `user_id`, `rbac_group_id` or `product`, fails with 400 if it explicitly names `plugin_name` as the sort field. It fails the same way if it gives a direction in `order` and names no field. The other sort fields are `invocation_count`, `install_count` and `distinct_user_count`, and unrecognized fields also produce 400. The field is named in `order_by`, whose default is `plugin_name`.

```
GET /v1/organizations/analytics/plugins?date=2026-03-02&group_by[]=product&order_by=invocation_count
```